Choosing a paid Claude plan starts with one question: is the subscription for yourself, or for a group of colleagues? Someone in an organization who wants their whole team working with Claude should look at the Team and Enterprise plans. A person paying for Claude on their own, as an individual consumer, is the audience for the Pro plan.